# Comparison: headers versus body in a Managed Agents webhook delivery

Every webhook that Anthropic sends for Claude Managed Agents arrives with three headers, `webhook-id`, `webhook-timestamp` and `webhook-signature`, and a JSON body that describes the event. Some header values duplicate the body, and some only look as though they do.

| Header | Body field it resembles | Same value? |
|---|---|---|
| `webhook-id` | top-level `id` | Yes, for example `whe_9d5c1f7e...` |
| `webhook-id` | `data.id` | No, `data.id` is the resource's ID |
| `webhook-timestamp` | top-level `created_at` | No, they are different clocks |

**The ID pair that matches.** The `webhook-id` header and the top-level `id` are one identifier in two places. It is assigned to the event, not to the delivery attempt, so each retry repeats it unchanged. A receiver that must avoid processing an event twice can key its record of handled events on whichever copy is more convenient. In the Python SDK, `client.beta.webhooks.unwrap()` verifies the signature and returns the parsed event, whose `event.id` is the body copy.

**The ID pair that does not match.** Inside `data` sits a second field called `id`. In a session event it holds something like `session_01XYZ...`, which names the session and not the event. This field is deprecated, and it has no relation to the `webhook-id` header. The prefixes help when reading a payload: `whe_` marks the event ID.

**The time pair.** The `webhook-timestamp` header is the clock for the delivery attempt, while `created_at` records when the event occurred. Code that asks when Anthropic tried to deliver should read the header.

All three headers should be passed to `unwrap()` untouched, together with the raw request body.